Odd activity shows up on a dispatcher's account at a courier company. The developer of the internal incident console has one blunt tool: delete the person from Claude Enterprise (claude.ai) and invite them back if the alarm proves false.

A gentler step exists in beta for Claude Enterprise organizations. The Claude Admin API's `POST /v1/organizations/users/{user_id}/sign_out` signs a member out of Claude on every browser and device while leaving them in the organization. It suits a security incident, a lost or stolen device, or investigating an account before deciding on removal. It requires an Enterprise Admin API key with `write:members` and the header `anthropic-beta: admin-user-sign-out-2026-10-08`.

The reach is wide: it covers the dispatcher's whole Claude account, including sessions in other organizations and on an individual plan.